An SRE wants to archive each finished session's debug log under its ID, and he has been guessing paths on disk. In a Claude Code self-hosted environment (public beta on Team and Enterprise plans), the `post-session` lifecycle hook, which runs after the Claude Code child exits and before workspace teardown, receives these values from the runner:

- `CLAUDE_RUNNER_SESSION_ID`: the session ID in tagged `session_...` form
- `CLAUDE_RUNNER_SESSION_UUID`: the same ID in canonical UUID form
- `CLAUDE_RUNNER_EXIT_REASON`: how the session ended
- `CLAUDE_RUNNER_WORKSPACE_PATHS`: colon-separated absolute paths of the working trees, empty for zero-repo sessions
- `CLAUDE_RUNNER_DEBUG_LOG_PATH`: the debug log, still on disk while the hook runs
- `CLAUDE_RUNNER_API_BASE_URL`: the Anthropic API base URL for session-scoped calls
- `GIT_CONFIG_COUNT`, `GIT_CONFIG_KEY_n`, `GIT_CONFIG_VALUE_n`: git settings the runner fixes for the git the hook runs, on Claude Code v2.1.280 or later

His hook can therefore be one line:

```bash
cp "$CLAUDE_RUNNER_DEBUG_LOG_PATH" "/var/archive/$CLAUDE_RUNNER_SESSION_ID.log"
```